The edit skill of the Canva plugin for Claude changes existing Canva designs. It does so with what the plugin's marketplace listing calls "a safe transaction-based protocol". According to the same listing, all edits go through a preview-and-approve flow before being committed, so that the user stays in control. An example request for this skill is "Edit the headline text in my Canva design".